A reader tracing what was proposed or decided about Model Context Protocol (MCP) transports needs the proposals and decision records, which are stored in a directory called `proposals`. A reader who wants the notes from a meeting opens the directory called `meetings` instead. Both directories belong to the GitHub repository of the MCP Transports Working Group, `modelcontextprotocol/transports-wg`.